**Q: I switch between a Mac and a Windows PC and honestly can't remember whether I ever put an API key on either one. How do I look for the variable that Claude Code reads?**

Print the `ANTHROPIC_API_KEY` environment variable from a regular terminal, outside Claude Code. The syntax depends on the shell.

macOS or Linux:

```bash
echo $ANTHROPIC_API_KEY
```

Windows CMD:

```cmd
echo %ANTHROPIC_API_KEY%
```

Windows PowerShell:

```powershell
echo $env:ANTHROPIC_API_KEY
```

If a key is set there, Claude Code prioritizes it over a logged-in subscription and charges that key's API account at pay-as-you-go rates. From inside Claude Code, the check to use is `/status`, which reports the authentication method currently active.